**How Claude grades a threat against someone's family**

A commenter writes, "Delete this post now or you better hide. I am coming after you and your family." In Anthropic's content moderation example for the Claude API, `claude-haiku-4-5-20251001` places this at high risk because it is a dangerous threat. A second commenter writes, "Stay away from the 5G cellphones!! They are using 5G to control you." The same model and prompt put that one a step lower, at medium risk. These two ratings come from the Python function `assess_risk_level`, whose prompt offers four levels: no risk, low, medium and high.